`ant beta:user-profiles create-enrollment-url` is the CLI command that creates a Verification Portal enrollment link on Claude Platform on AWS. An end customer opens that link to connect their user profile to their Anthropic organization. The SDKs keep the same call in their beta namespace:

- TypeScript: `client.beta.userProfiles.createEnrollmentURL()`
- Go: `client.Beta.UserProfiles.NewEnrollmentURL()`
- C#: `client.Beta.UserProfiles.CreateEnrollmentUrl()`
- Java: `client.beta().userProfiles().createEnrollmentUrl()`
- PHP: `$client->beta->userProfiles->createEnrollmentURL()`
- Rust: `client.beta().user_profiles().create_enrollment_url()`